Eleven read-only agent skills for TikTok advertising work come bundled in one Claude marketplace plugin. An advertiser who wants a campaign audit, a diagnosis of Pixel and Events API, a plan for Spark Ads and creative tests, or a review of Smart+, budgets, targeting and catalog performance is covered by the listed scope. On claude.com the plugin appears under the name TikTok Ads Optimizer - Automations.app.